**Looking things up in the wrong order**

A furniture retailer's chat assistant has Claude draft an answer about sofa dimensions, then searches the product database afterward to catch errors. Many drafts get thrown away.

Retrieval augmented generation (RAG) reverses the sequence. The technique combines information retrieval with language model generation, and the retrieval happens at runtime, when a query is sent:

1. Relevant information is retrieved from an external knowledge base or set of documents, based on the input prompt.
2. That information is passed into the context window, the text that the model can reference while generating, along with the original query.
3. The model uses the information to guide its output.

For the retailer, this means fetching the matching product records first and sending them to the Claude API together with the shopper's question.